**Turns out the `tunnel-setup` Secret on our Claude Enterprise MCP tunnel held some other key instead of a setup token. I deleted the Secret, so that key is dead now, isn't it?**

No, an API key or token stored there by mistake remains valid. What to do depends on what it was:

* **A connect token that an install uses:** Replace the connect token rather than revoking it.
* **Anything else:** Revoking cuts off its other uses, so find those first, then have it revoked.

If it was a setup token belonging to a different tunnel, look for it on that other tunnel's page. For research preview tunnels, this guidance starts at release 3.0.0.